The ticket on a platform engineer's board at a hotel-concierge chatbot company reads "point Claude's encrypted prompt copies at our bucket and key." The company's only Claude Console organization is managed through a cloud provider, and its Cloud KMS key lives in a different Google Cloud project from the chatbot.

This work uses the data controls API, in beta on the Claude API, which sets keys and buckets for Enterprise Frontier Safeguards (EFS, also in beta) on Google Cloud's Agent Platform. Three things must be in place first:

- A Claude Console organization that isn't managed through a cloud provider, so the existing one won't do.
- Proof of ownership of each project that sends requests or holds a key or bucket, which here includes the key's project.
- Anthropic's approval to set keys and buckets.

The setup guide from the Anthropic account team explains how to meet each requirement.